The riv2025-long-horizon-coding-agent-demo, Anthropic's archived AWS re:Invent 2025 demo of an autonomous coding agent, moves from a GitHub issue to a deployed app through a fixed chain of workflows and scripts. Its CLAUDE.md lays out the execution flow this way:

```
GitHub Issue (with reaction)
  → issue-poller.yml (detects approved issues)
  → agent-builder.yml (acquires lock, invokes AgentCore)
  → bedrock_entrypoint.py (clones repo, resolves config)
  → claude_code.py (wraps Claude SDK, runs agent session)
  → Claude builds the app, commits to agent-runtime branch
  → deploy-preview.yml (builds and deploys to CloudFront)
```

AgentCore here is AWS Bedrock AgentCore, the service the agent's container runs on.